**New tokens arrived: writing them over the stored credential**

A token refresh has produced `xoxp-new-...`, `xoxe-1-new-...` and a later expiry, while a Claude Managed Agents vault (beta) still holds the old MCP OAuth values. The existing credential can take the new ones directly. A Java program packs the access token, expiry and refresh token into update objects and sends them with the credential and vault IDs. The Anthropic Java SDK method for this is `client.beta().vaults().credentials().update`.

```java
var newAuth = BetaManagedAgentsMcpOAuthUpdateParams.builder()
    .accessToken("xoxp-new-...")
    .expiresAt(OffsetDateTime.parse("2026-05-15T00:00:00Z"))
    .refresh(BetaManagedAgentsMcpOAuthRefreshUpdateParams.builder()
        .refreshToken("xoxe-1-new-...")
        .build())
    .build();

client.beta().vaults().credentials().update(credential.id(),
    CredentialUpdateParams.builder().vaultId(vault.id()).auth(newAuth).build());
```